To write tasting notes for thousands of bottles, a wine importer submits large batch jobs to Claude. Its developer has drafted a script that would resubmit every request in a batch whenever the company's key vault goes offline.

Claude Platform's Message Batches API already covers this case. The importer's workspace uses a customer-managed key (CMEK), which is held in the customer's own key management service and used by Anthropic to encrypt data; access is through Enterprise Frontier Safeguards (beta) or Enterprise Data Controls. When that service can't be reached, requests can succeed for up to an hour and then fail. The Message Batches API retries those requests automatically until the key is available or the batch expires.

Expiry is the limit: the retries end there. The developer's job is to restore access to the key management service before the batch expires.